**C# dev, two quick things for Claude Platform on AWS: package name and class name?**

The package is `Anthropic.Aws` and the class is `AnthropicAwsClient`. Add the package from the command line:

```
dotnet add package Anthropic.Aws
```

Then create the client:

```csharp
var client = new AnthropicAwsClient();
```

Claude Platform on AWS is the Anthropic-operated service with SigV4 authentication, AWS IAM access control and AWS Marketplace billing; it is not Amazon Bedrock. The client needs an AWS region and a workspace ID, which can come from the `AWS_REGION` and `ANTHROPIC_AWS_WORKSPACE_ID` environment variables, and neither has a default. Model IDs are bare first-party strings such as `claude-opus-5-6`.